**Q: The agent in the claude-quickstarts docker-memory demo can run arbitrary bash. If it dumps its environment variables, my understanding is that it still can't reach other sessions. True?**

True. The demo splits access across three credentials, each with its own blast radius. Your org credential (`ant auth login` or `ANTHROPIC_API_KEY`) runs `ant apply` and creates sessions, and it never reaches the sandbox host. The environment key lives only in the `start.sh` poller and can only claim work. Each container holds only its own session's token. An agent that reads its environment finds just that token, so it cannot claim other sessions' work or read their memories. The memory endpoints also reject the environment key outright.